*Asked by someone new to Claude models:* I keep seeing the phrase "system card" next to Claude Sonnet 5.5. Is that the same thing as the system prompt, or some kind of spec sheet?

**Answer:** It's neither. The Claude Sonnet 5.5 system card is a document that records the safety evaluations Anthropic ran on the model and the deployment decisions made for it. You'll find it on anthropic.com:

https://www.anthropic.com/document/claude-sonnet-5-5-system-card

The system prompt is a different item: the instructions Claude Sonnet 5.5 uses on claude.ai and the Claude apps, published in the Claude Platform release notes. Specs such as the 1M-token context window and 128K max output are on the model's overview page. Open the system card when your question concerns safety evaluation or deployment decisions.